Comparing two subsidiaries side by side is the goal of a small web page at a packaging distributor. Its developer joins last spring's saved Claude security results for one subsidiary with today's results for the other, using the human-readable title as the join column.

That column is unstable. In Security posture results from the Claude Compliance API, `display_name` is English display text whose wording can change. The field to join on is `id`, the control's identifier, which is the same for every organization and never changes. For example, the control shown as "Directory sync (SCIM)" has the `id` `directory_sync_enabled`.

In Python, with `old` and `new` as parsed responses:

```python
old_by_id = {c["id"]: c for c in old["controls"]}
for c in new["controls"]:
    before = old_by_id.get(c["id"])
```

The page can still print `display_name` as the row title.